Skipping integration challenges and starting directly on features was possible for Zencoder's engineers for two reasons given in Anthropic's case study. One was a set of "clean, well-documented APIs." The other was the use of industry-standard patterns, above all support for MCP, something the AI coding agent company had adopted beforehand. Both qualities are attributed to the Claude Code SDK, which Zencoder brought into its agent platform.